**Claude Tag: what setup does and in what order**

Claude Tag is Claude working inside a team's Slack channels. It is offered on Team and Enterprise plans of claude.ai, on Anthropic's first-party service. Individual plans (Free, Pro, Max, and Ultra) don't include it, and neither do third-party deployments.

Setup has two results: it connects Claude to the Slack workspace, and it turns Claude Tag on. Access to other tools, such as an issue tracker or a data warehouse, is given to Claude afterward.

The setup page at `claude.ai/admin-settings/claude-tag` presents up to four steps, always in this order:

1. **Pair your Slack workspace.** The Claude app is installed in Slack and a pairing code from Slack is redeemed on the setup page.
2. **Connect GitHub.** Only organizations that haven't installed the Claude GitHub App see this step, and they can skip it.
3. **Buy usage credits.** This step appears only when the organization pays by card in US dollars and has no credits.
4. **Launch Claude Tag.** Claude is added to channels and Claude Tag is turned on.

An organization that already has the GitHub App and already holds credits therefore goes from pairing directly to launch.

Pairing and launching do different jobs. Pairing applies to the whole Slack workspace, but a paired workspace doesn't yet get answers from Claude. Until the launch step is finished, a mention of Claude returns a notice that begins "Claude isn't on in this channel yet." Once launch is complete, people can tag Claude in any channel it has joined, unless Claude Tag has been limited to specific channels.